A designer wants to adjust a booking screen but does not write code, and her request has waited weeks for a free developer. She asks whether she could ever ship it herself.

At Doctolib, product managers and designers can. Anthropic's case study explains that a pull request, a proposed code change, no longer has to belong to the person who writes the code. The designer or product manager states clearly what they want, and one of Doctolib's remote agents, built on Claude Code, takes over. It breaks the work down and adjusts the requirements to fit the codebase, best practices and guardrails. It opens the pull request, keeps it current, and folds in feedback from human reviewers and review agents. Merging waits for approval: once the change is approved, the agent merges it and runs checks to confirm the outcome.